**Knowing when to skip the login form for a connector**

In the beta of signing in with Claude, a connector's authorization server can tell which option a person chose in Claude's dialog box by reading the incoming request. Here is a request after a click on **Continue with Claude**, where `CLAUDE_CLIENT_ID` stands for the client ID the server uses for Claude:

```text
https://auth.example.com/authorize?response_type=code&client_id=CLAUDE_CLIENT_ID&...&idp_hint=claude
```

The signal is `idp_hint=claude`, Claude's way of asking the developer to bypass the login form and sign the person in with Claude. After a click on **Use a different login**, the request arrives without that parameter.